**What outcomes can a batch request have in the C# SDK?**

*I handle success and error when reading Claude message batch results in C#. Does that cover everything, or are there other cases?*

There are two more. In the Anthropic C# SDK, each item returned by `client.Messages.Batches.ResultsStreaming(batch.ID)` has a `Result`, and `item.Result` offers four methods for picking the outcome of that Message Batches API request: `TryPickSucceeded`, `TryPickErrored`, `TryPickCanceled` and `TryPickExpired`.

Your existing branches probably look like this:

```csharp
if (item.Result.TryPickSucceeded(out var ok))
{
    // read ok.Message.Content
}
else if (item.Result.TryPickErrored(out var failed))
{
    // read failed.Error.Error.Type.Raw()
}
```

A canceled or expired request needs its own handling, so add branches that use `TryPickCanceled` and `TryPickExpired` to account for all four outcomes.